For teams that want Claude models hosted on Azure, the route that Anthropic announced as generally available is Microsoft Foundry. Anthropic's changelog stated the change this way: "Claude models are now generally available in Microsoft Foundry, hosted on Azure." The earlier Foundry preview continued as a separate choice, called the hosted on Anthropic option.